**What does bare `ant apply` do?**

*No path, no flags. Does it scan my whole repo?*

It works from the lockfile. `ant apply` is the `ant` CLI command that keeps Claude API resources in sync with files, and `claude-lock.json` is the lockfile where it records the ID of the resource each file created. Run with no arguments, it reconciles all the files tracked there:

```bash
ant apply
```

New files are handled separately. At a terminal, the command also shows resource files under the lockfile's directory that aren't tracked yet and asks whether to add them. A bare `ant apply --yes`, as you might use in CI, skips a newly added file, so name the directory there: `ant apply --yes .`.